# Troubleshooting: Claude Code spinner tips don't appear as expected

These entries cover the tips that rotate in the spinner line while Claude works, including custom ones from `spinnerTipsOverride`. Tip objects, `tipsFile`, and `label` need v2.1.247 or later and are honored only from user, `--settings`, and managed settings.

**No tips at all.** Check `spinnerTipsEnabled`, shown in `/config` as **Show tips**. It defaults to `true` and can be set in any settings file. A value of `false` hides every tip, custom ones too.

**Built-in tips show despite `"excludeDefault": true`.** That field hides the built-in tips and leaves only yours, and project and local settings can't supply it. Claude Code also keeps the built-in rotation when none of your tips load, for example when `tipsFile` doesn't exist or all entries are invalid.

**Edits to the tips file are missing.** Claude Code reads `tipsFile` once per process, so restart. Confirm that the path is absolute or begins with `~/`, and that the local JSON file is within 256 KB and holds an array or an object with a `tips` array. Server-managed settings can't set the field; use inline `tips` there or an on-disk `managed-settings.json`.

**Some tips never load.** At most 200 are read across `tips` and `tipsFile`. An invalid entry is dropped with a debug warning, and the settings file is not rejected.

**One tip repeats and another vanishes.** Consider these user settings:

```json
{
  "spinnerTipsOverride": {
    "label": "Acme tip",
    "tips": [
      "Run /review before opening a PR",
      {
        "id": "gateway-errors",
        "text": "Seeing 5xx errors? Check the gateway status page first",
        "cooldownSessions": 5,
        "priority": 2
      }
    ]
  }
}
```

Both appear as `Acme tip: ...`. The string can recur next session. `gateway-errors` wins a tie against priority `0`, then stays hidden until five sessions later.